Streaming thinking summaries on Claude Platform is eligible for zero data retention, abbreviated ZDR. The feature streams a summary of Claude's reasoning and then the answer, and it is requested by setting `display` to `"summarized"` in the `thinking` field. The ZDR eligibility carries one condition, which is that restrictions apply to Covered Models.